**DNS tunneling as a residual exfiltration channel for agent pods**

Data can still leave an agent pod by DNS tunneling in Anthropic's pod-per-session Kubernetes example for the Claude Agent SDK, part of claude-cookbooks. The channel exists because the example allows port 53 to any resolver, a setting kept so node-local DNS caches continue to function, and it applies no egress control at the DNS level. The rule can be made stricter on clusters that talk to kube-dns/CoreDNS directly. Instructions for doing so are in a note inside `manifests/network-policy.yaml`.